**Q: What does the write-up for a single claim look like in a claude-for-legal marketing review?**

Anthropic's marketing-claims-review skill, in the product-legal plugin, gives Claude this template for each claim:

```markdown
**Claim:** "[exact quote]"
**Type:** [Specific factual | Comparative | Implied | Absolute]
**Substantiation on file:** [Yes — link | No | Unknown]
**Call:** [✅ Fine | ⚠️ Needs substantiation | ⚠️ Needs rewording | 🔴 Cut]
**Suggested fix:** "[alternative phrasing that keeps the energy]"
**Why:** [one line]
```

Each block therefore holds the exact quote, its type, the status of its substantiation, one of four calls, a replacement phrasing and a one-line reason. In the finished review, the blocks are grouped by call: 🔴 first, then ⚠️, then ✅.